Two questions settle whether a person can set up inline checks of prompts by an AI security server. The first is the kind of organization: it must be Claude Enterprise, which rules out Claude Platform organizations (API access through the Platform), and the checks aren't offered on Google Cloud or Amazon Bedrock. The second is the person's role: only an Owner or Primary owner has `organization:manage`, the required permission. Someone who meets both conditions can configure Inference hooks.